**Requirements for `/project` in Claude Code**

`/project` sets the claude.ai Project that a Claude Code session's usage is reported under. It has these prerequisites:

- Claude Code v2.1.345 or later
- feature-flag fetching
- sign-in with a claude.ai account
- the Anthropic API used directly, not an LLM gateway, a Claude apps gateway, a custom `ANTHROPIC_BASE_URL`, Amazon Bedrock, Claude Platform on AWS, Google Cloud's Agent Platform, or Microsoft Foundry
- a session that isn't a cloud session
- `CLAUDE_CODE_ATTRIBUTION_HEADER` not set to `0`

Availability is on Enterprise plans and depends on the organization's data and compliance setup.